"Work through grant options in chat" is a Claude Academy use case for Claude.ai, filed under research and listed at about 15 minutes. In it, Claude plots every grant funder in a single view that carries four dimensions: odds of success, award amount, deadline and effort. The user then filters the view, tests scenarios, asks Claude for a prioritization and narrows the field to a shortlist. The method is meant for decisions with more dimensions than one sort order can show, since sorting by any single column brings one thing forward and hides the others.